**We started a code channel from our #platform channel in Slack. Our gateway allows #platform's Claude Tag agent but rejects requests from the new channel. Shouldn't it inherit the same identity?**

It doesn't have to. In Claude Tag, a code channel is a Slack channel dedicated to one piece of work, and it can use a different subject from the channel it was started in. The subject is the `sub` claim of the identity token, so a rule pinned to #platform's exact subject may not match the code channel's tokens.

Look up the code channel's subject on its own page in the console, or find it in your logs. If the value comes from a log, confirm it begins with your organization's **Subject prefix**, `wimse://identity.anthropic.com/org/<your organization ID>/agent/`, before you add it to the rule.